On the import-editing route to `anthropic` Python SDK 1.x, the list of outgoing types to search for is short. Only annotations and `isinstance` checks applied to objects that the SDK returns are affected, and each fix swaps the module prefix from `httpx` to `httpx2`, its API-compatible fork. The attributes stay identical, so the surrounding logic remains as it was. Four names change:

| 0.x name | 1.x name |
|---|---|
| `httpx.Response` | `httpx2.Response` |
| `httpx.Request` | `httpx2.Request` |
| `httpx.Headers` | `httpx2.Headers` |
| `httpx.URL` | `httpx2.URL` |